A change landing between review cycles either fixes a reported finding or introduces a problem the reviewer has not seen. To test a resumed agent on both, the Claude Cookbook's scheduled repository reviewer, built with the Claude Agent SDK for Python, makes one edit of each kind. The fix below should move its finding to resolved. The new bug, an unlimited retry loop, goes into a file unknown to run 1, so spotting it shows a fresh look at the code. The two files are `app/math_utils.py` and `app/retry.py`.

```python
def divide(numerator, denominator):
    if denominator == 0:
        raise ValueError("denominator must be non-zero")
    return numerator / denominator
```